**The five SPC rows required by root-cause-capa**

The root-cause-capa skill in Anthropic's Claude for Manufacturing plugin requires five statistical process control (SPC) rows in its figures block whenever measurements exist: the centreline, the UCL (upper control limit), the LCL (lower control limit), the basis (which chart, how many points, which runs), and the run rule checked together with its result. They are printed even when the process was in control, because "computed, no drift found" is a result. The one run that omits them is a run with no measured characteristic, and it says so under *checks that could not run*.